**Claude Design in the desktop app**

Claude Design has a place in the sidebar of the Claude desktop app. Anthropic described this as a new home for the product when it announced the beta update of June 17, 2026. That same update made Claude Design keep to a user's design system across projects and allowed editing directly on the canvas.